A Claude Enterprise organization that already calls the Compliance API's chat, file, and project endpoints can begin pulling session transcripts with the credentials it has. There is no key to create, no scope to add, no setting to change and no client to update. The reason is that the session endpoints authenticate with the same Compliance Access Key and require the same scope, `read:compliance_user_data`.